Devon has just moved into a new apartment, and the neighbor across the hall, who speaks French, has knocked with a question. Devon has Claude on his phone and wants a spoken back-and-forth instead of pasted text.

Live translation handles this. It is in beta on Pro, Max, and Ultra plans in Claude for iOS (iPhone only) and Claude for Android. Devon starts it from an ordinary chat:

1. He opens Claude on his phone and starts a chat.
2. He asks Claude to translate, for example, "Help me talk with someone who speaks French."
3. A card appears with two languages. He checks them and taps either one to change it.
4. He tells the neighbor that AI is translating and that the conversation will be saved as text in his chats, then puts the phone between them.
5. He taps "Start."